**Q: What is an MCP tunnel, in plain terms? I keep seeing the name and can't tell what problem it solves.**

An MCP tunnel is a path from Claude to a Model Context Protocol (MCP) server that is private. When a server lives inside your private network, the tunnel gives Claude a way to reach it, so you can use that server with Claude Platform or with Claude Enterprise. The tunnel's connections start inside your network, which means your firewall needs no inbound rules.

Availability differs by product. MCP tunnels are available in Claude Enterprise, where you ask your Anthropic account team for access. On Claude Platform they are in research preview, and you request access to that preview.